The Claude API, Claude Platform on AWS and Claude Models on Google Cloud (Anthropic managed) each offer search results through two APIs: the Messages API and Managed Agents. Both are marked available for all models. Search results are `search_result` content blocks that supply Claude with your own text plus its source and title. Usage differs between the two APIs, since Managed Agents takes the blocks only in tool results.